"Claude in Microsoft Foundry: Tool Integrations in Practice" is an on-demand webinar listed on claude.com. Its premise is that a single well-crafted prompt only gets an agent so far, and it shows how to take agents further with the tool integrations available for Claude in Microsoft Foundry hosted on Azure. The session builds workflows from scratch and covers the setup choices that matter most, along with how to get them right from the start. Its featured speakers are Amanda Wong (Applied AI at Anthropic) and Haoran Cheng (Product Manager at Microsoft).